Asking twelve different questions about the same long cached document can cost one cache write and eleven reads on the Claude API, provided the calls do not all start together. The first call goes out alone. As soon as its first token streams back, long before the answer finishes, the other eleven are released. Because a prompt cache entry is readable once the first response starts streaming, this is the recommended ordering for fan-out patterns.